The "Example Playground" is an area at the bottom of each lesson in Anthropic's Prompt Engineering Interactive Tutorial, a prompting course that is no longer maintained. In it, learners are free to experiment with the lesson's examples and see for themselves how changing a prompt can change Claude's responses. The course also supplies an answer key, which its README links as a Google spreadsheet.